The Tomorrow.io Weather MCP App is operated through ordinary questions, according to its listing in the Claude marketplace. The user simply asks, and Claude renders the right widget automatically. The listing gives three sample prompts: "What's the weather in Tokyo?", "Compare air quality in LA and Beijing", and "Is there wildfire risk near me?" A widget here means an interactive visualization displayed inside the conversation.